A moving company's truck-loading helper copies a prompt that served well on another model: "Think about weight, keep thinking about fragile items, then answer." On Claude Opus 4.5, called through the Claude API without the `thinking` parameter, the developer finds the replies less predictable than expected.

Omitting that parameter leaves thinking off on Claude Opus 4.5, so this prompt is chain-of-thought prompting: asking the model to work through the problem before giving its result. In that state, Claude Opus 4.5 is particularly sensitive to the word "think" and its variants.

The change to try is vocabulary. "Consider," "evaluate," and "reason through" are the suggested alternatives:

```text
Consider the weight of each item, evaluate which ones are fragile, and reason through the loading order. Put the final order in <answer> tags.
```

The `<answer>` tags let the app extract the result.